**Keeping the 3 to 5 most-used tools loaded**

An AI agent's 3 to 5 most-used tools are best left loaded, so that Claude reads their definitions directly, and this is the number Anthropic suggests. The reason is speed. A deferred tool saves tokens but needs a lookup step before Claude can use it, which slows the agent a little. Paying that cost for a tool needed in nearly all requests is a poor trade. In the Claude API's tool search feature, keeping a tool loaded means not adding `defer_loading` to its definition.